Claude Managed Agents places three limits on web domain lists that the Messages API does not. First, any `allowed_domains` or `blocked_domains` list stops at 64 domains. Second, every domain has to be ASCII, whereas the Messages API accepts Unicode entries while recommending against them. Third, domains listed for the `web_fetch` tool cannot include a path. These lists control which sites `web_search` and `web_fetch` reach, and in Managed Agents they are Beta, requiring the `managed-agents-2026-04-01` header.